**Q: My editor can jump to where a function is defined and flag type errors. Does Claude Code have anything like that, or does it only search text?**

It does have that. The built-in `LSP` tool gives Claude Code code intelligence via language servers. Through it, Claude can jump to definitions, find references, and report type errors and warnings. If you ask where a function is defined or where it is used, definitions and references are what `LSP` supplies, and the type errors and warnings come by way of the language servers too. That is a separate tool from `Grep`, which searches for patterns in file contents and is absent by default on macOS, Linux, and WSL.